**How a hidden credential folder can become readable**

Granting write access to a folder like `~/.aws`, whether through `--add-dir` or the `filesystem.allowWrite` setting in your user settings, can also let Claude Code's sandboxed shell commands read it. Launching Claude Code from inside that folder can do the same. On Linux and WSL2 there is a third case, in which the folder gets created or replaced once a command is already running. All three are exceptions to the Bash sandbox's default hidden-credentials list, which needs v2.1.341 or later on macOS, Linux, or WSL2.